A caller who has written to a Claude Managed Agents memory store through the API on Amazon Bedrock can list just those writes and skip versions from other authors. The beta List Memory Versions endpoint does not narrow results this way unless asked, because the switch is false by default. Turning it on means setting the boolean query parameter `created_by_me` to true.

```http
GET /anthropic/v1/memory_stores/memstore_01Wf3kQ8tZxB2mVr7HcJ4aNd/memory_versions?created_by_me=true
```